**Code review: a platform check for the Claude Files API**

A pull request adds a Python lookup table that records where the team's app may use uploaded files. The Files API stores a file once and returns a `file_id`. Two products can consume that ID: the Messages API, through a `document`, `image` or `container_upload` block, and Managed Agents, which mounts files in a session's sandbox or reads a `file_id` from a `user.message` event.

```python
FILES_SUPPORT = {
    "claude_api":   {"messages": True,  "managed_agents": True},
    "aws":          {"messages": True,  "managed_agents": True},
    "google_cloud": {"messages": True,  "managed_agents": False},
    "foundry":      {"messages": False, "managed_agents": True},
}
```

**Comment on `google_cloud`.** The `False` is wrong. Claude Models on Google Cloud (Anthropic managed) has the same support as the Claude API and Claude Platform on AWS: Managed Agents can use the Files API there, on all models.

**Comment on `foundry`.** Both values are reversed. Microsoft Foundry (hosted on Anthropic) offers the Files API through the Messages API on all models. That is the only API listed for files on Foundry, and Managed Agents has no entry there.

**Suggested fix:**

```python
FILES_SUPPORT = {
    "claude_api":   {"messages": True, "managed_agents": True},
    "aws":          {"messages": True, "managed_agents": True},
    "google_cloud": {"messages": True, "managed_agents": True},
    "foundry":      {"messages": True, "managed_agents": False},  # not listed
}
```

**Comment on the shape of the table.** After the fix, the `messages` column is `True` in every row, because the Messages API works with files on all four supported platforms. Only the `managed_agents` column varies, covering three platforms out of four, so that is the one check the calling code needs to make.